**Hackathon briefing: five tracks for a weekend of building with Claude**

Welcome, teams. Claude is designed to excel in a variety of tasks, and Anthropic has published in-depth production guides for five common use cases. This weekend's tracks follow those five guides, so each team has a starting point before it writes any code.

**Track A, ticket routing.** Take a large pile of customer support tickets, have Claude classify each one, and send it to the right place. The ticket routing guide gives best practices for doing this at scale.

**Track B, content moderation.** Pick this track if your idea involves screening what people post. The content moderation guide presents techniques and best practices for two things, content filtering and general content moderation with Claude.

**Track C, legal summarization.** Turn long legal documents into summaries. The guide for this track uses Claude with two goals in view, pulling out key information and making research faster.

**Track D, commerce agent.** Build either a shopping agent or a merchant agent. Teams on this track can begin from the open-source blueprint in the commerce agent guide.

**Track E, customer support agent.** Build a chatbot with Claude that is intelligent and aware of context, following the customer support agent guide.

Tracks A and E both concern customer support, so check which one fits your idea. A project that sorts and directs tickets belongs in Track A, and a project that chats with the customer belongs in Track E.